Marcus inherits a Claude Code plugin called `claude-runbooks` from the operations engineer before him. Everyone on call has it installed and it loads each morning, yet `claude plugin tag` turns the name down. He suspects that the plugin is broken.

The plugin is fine, and the refusal is about its name. `claude plugin validate` raises a reserved-name error for a name that passes as one of Anthropic's own, which includes any name that starts with `claude-`. Two other commands, `claude plugin init` and `claude plugin tag`, refuse every name that draws that error.

Installing and loading are unaffected: Claude Code still installs and loads a plugin whose name those two commands refuse. That explains why the team's copies work. To use `claude plugin tag`, Marcus needs a `name` in `plugin.json` that isn't reserved, such as `oncall-runbooks`.